**Q: How does buyer's counsel locate the contracts behind a schedule built with the claude-for-legal material-contract-schedule skill?**

They use the VDR cite on each entry, a reference to the document's location in the virtual data room. The pre-delivery cross-check in the `material-contract-schedule` skill, part of the corporate-legal plugin in anthropics/claude-for-legal, requires every entry on the material contracts schedule to carry one so that buyer's counsel can find the underlying document. The skill's schedule template puts the cite at the end of an entry:

```markdown
1. [Agreement Title], dated [date], between [Target] and [Counterparty].
   [Brief description if the format calls for it.]
   [VDR: path]
```

The VDR reference comes from the diligence inventory. If a field is missing, the skill tells Claude to flag it and not guess.